**Six fingers again. Fix?**

The QuickDesign skill in anthropics/claude-plugins-community warns that the Nano Banana 2 image model hallucinates hands and wrists when a subject holds a partially occluded prop. The failures it lists are severed wrists, six-finger grips, floating hands and props phasing through fingers. It offers three prompt-level mitigations. Switch to a two-hand pose when a single-hand grip keeps failing, since the skill says Nano Banana 2 handles two-hand grips far more reliably. Add explicit contact verbs, such as "palm wrapped around the heel, fingers gripping the toe". And include an anatomy guard clause: "exactly five fingers per hand, no extra digits, anatomically correct hands and wrists".